**One y value, three possible divisors**

A 1920×1080 screenshot is scaled to 1456×819 and sent to a standard-tier Claude model, which pads it to 1456×840. Suppose Claude places a button at y = 273. Dividing by 819, the height that was uploaded, gives about 0.333, which is correct. Dividing by the padded 840 gives 0.325, and dividing by the original 1080 gives about 0.253; both are wrong. The same rule holds for x. Normalizing coordinates for a pre-resized image always uses the sent image's dimensions.